**Q: `gh pr` gets rejected in my Claude Code cloud session, yet `gh workflow list` is fine. Do I need to run `gh auth login` first?**

Logging in isn't the fix. GitHub's `gh` CLI is pre-installed in Claude Code cloud sessions and reads `GH_TOKEN` automatically, so `gh auth login` isn't needed. The difference is which API each subcommand uses. The GitHub proxy, which authenticates the session's GitHub requests, rejects subcommands that use GraphQL, such as `gh pr` and `gh issue`. Subcommands that use the REST API, such as `gh workflow list`, work.

For reading issues, listing pull requests, fetching diffs, or posting comments, Claude has built-in GitHub tools. When you need an operation those tools don't cover, ask Claude to call the REST API with `gh api`.